If your Linked billing app on Claude Platform (beta) isn't live yet and receives `access_denied`, one cause is a person missing from that app's **Test users** list: the approval page turned them away and they returned to your app. Lists are kept per app, so being named on another app doesn't help. The restriction shows in the **Who can link** setting, locked at **Test users only** until the app goes live.